**Q: Our team already has a codebase and a set of components. What does the Wonder plugin for Claude say it can do for a team like ours?**

Wonder's listing in the Claude marketplace names three things. You can generate UI (user interface) from your code, you can sync designs and components, and you can ship faster. The listing's own wording is "Generate UI from your code, sync designs and components, and ship faster." These are Wonder's claims about its product, and the listing attaches no figure to the speed claim. All three are tied to Wonder's design canvas, which Claude can read and write to and on which every design is real code.